A developer on a virtual-classroom team has the teacher's screen appearing nicely for pupils, and now has to clear the viewing area once the teacher finishes presenting.

His app uses the Zoom Video SDK for Web and displays shares with `attachShareView`, the SDK 2.2.10+ method that returns a VideoPlayer element. The matching cleanup call is `stream.detachShareView(userId)`, made when the `active-share-change` event reports `'Inactive'`. Its result may be an array of elements or a single element, so the example in the partner-built Zoom plugin of Anthropic's knowledge-work-plugins repository handles both shapes. It tests with `Array.isArray`, removes each element of an array, and otherwise removes the single element if there is one.

```javascript
const elements = await stream.detachShareView(userId);
if (Array.isArray(elements)) {
  elements.forEach(e => e.remove());
} else if (elements) {
  elements.remove();
}
```